# Internal record versus outgoing email in oc-status

The oc-status skill in the litigation-legal plugin of Anthropic's anthropics/claude-for-legal repository exists because, in its words, writing the same weekly status request across 5–15 matters is "mechanical cognitive tax": content, audience and tone stay consistent from week to week. The skill drafts, and counsel reviews and sends. That division of labor creates two related documents, and the skill treats them differently.

| | Markdown draft | Email that is sent |
|---|---|---|
| Role | Internal record of the request | Message to outside counsel on a retained matter |
| Where it lives | `oc-status/[YYYY-MM-DD]/[slug].md`, one email per file | Sent by counsel after review |
| Marking | Work-product header | House privilege marking from `CLAUDE.md` |

The draft path sits under `~/.claude/plugins/config/claude-for-legal/litigation-legal/`, and `[slug]` is the matter's short identifier. A `_summary.md` in the same dated folder records what ran, what was skipped and why.

The marking is the main difference. According to the skill, the work-product header applies only to the internal record. The outgoing email is itself a privileged communication, so the top of the sent message should carry the house marking from the privilege conventions in the plugin's `CLAUDE.md` instead. The typical wording is:

```
Privileged & Confidential — Attorney-Client Communication / Attorney Work Product
```

`CLAUDE.md` shapes other parts of the email too. Its outside counsel directive style sets the subject line, with `[Matter: [matter name]] — Weekly status update` as the fallback. Its signer default for outside counsel directives supplies the name, role and contact in the signoff. Its budget posture determines whether the budget cadence is monthly, quarterly or on-request.